**`CLAUDE_RUNNER_SESSION_UUID` and `CLAUDE_CODE_REMOTE_SESSION_UUID`**

`CLAUDE_RUNNER_SESSION_UUID` and `CLAUDE_CODE_REMOTE_SESSION_UUID` are variables set by the Claude Code self-hosted runner. Version 2.1.328, released on November 19, 2026, changed the runner so that both were set for the session itself and for three of its hooks: `checkout`, `post-session` and `spawn-runner`.